# How to Serve Customers in Many Languages with One Claude Chatbot

A customer support chatbot built with Claude can handle customers in many languages, so a separate bot for each market is unnecessary. These steps use the Messages API with the Python SDK.

**1. Skip the setup search.** Multilingual support is always on in the Messages API. An ordinary request already has it.

**2. State the response language.** Claude infers a language from the conversation, but production applications should name it explicitly. The system prompt is the most reliable place, because the instruction stays stable across turns. When customers pick a language at runtime, insert their choice there:

```python
client = anthropic.Anthropic()

language = "French"  # chosen by the customer

message = client.messages.create(
    model="claude-opus-5-6",
    max_tokens=1024,
    system=f"Always respond in {language}, regardless of the language the user writes in.",
    messages=[{"role": "user", "content": "How do I reset my password?"}],
)

print(message.content)
```

**3. Improve the prompt.** Prompt engineering, the practice of writing instructions to get better results, is as useful here as elsewhere: its general techniques raise the quality of multilingual output. For more fluent replies, you can ask Claude to use "idiomatic speech as if it were a native speaker."

**4. Evaluate language by language.** Decide what counts as a successful support answer, then use general evaluation methods to measure output quality in every language the chatbot supports. Performance varies by language, so a bot offered in French, Korean and Bengali needs results for all three.